A server URL that ends in `/sse` selects the older SSE transport when you add a remote MCP server to Claude as a custom connector. Some forms of the **Add custom connector** dialog also include a transport setting, and the only reason to alter it is that the server's documentation says so. When present, it sits at **Advanced > Transport**.